**Q: I assumed `.describe()` on MCP tool parameters was only documentation for other developers and never reached Claude. Can I skip it?**

No, the text does reach Claude. The `build-mcp-server` skill's tool-design reference (in the `mcp-server-dev` plugin) explains that `.describe()` text shows up in the schema Claude sees, and it says to describe every parameter:

```typescript
{
  query: z.string().describe("Keywords to search for. Supports quoted phrases."),
  status: z.enum(["open", "closed", "all"]).default("open")
    .describe("Filter by status. Use 'all' to include closed items."),
  limit: z.number().int().min(1).max(50).default(10)
    .describe("Max results. Hard cap at 50."),
}
```

Optional parameters need a hint too. In place of an optional parameter with no explanation, the reference recommends something like `.optional().describe("Defaults to the caller's workspace")`.